Replaying a stored Claude Haiku 5.5 conversation means sending its earlier turns, including `thinking` content blocks, back to the Claude API. When an application currently does this through a different account, the fix is to send each conversation through the account that produced its thinking blocks. The reason is that Claude Haiku 5.5 thinking blocks function only in their originating account or in one linked to it.